**Same Word doc, two chats, label in only one. What gives?**

*A colleague uploaded the identical file twice and the Claude Compliance API disagrees with itself.*

Check whether code execution was off in the second chat. Word and PowerPoint files in a chat with code execution off reach Claude only as text and have no Microsoft Purview sensitivity labels in the API. Text that arrives through Claude connectors is another example of unlabeled content.

For chat files that do have labels, you can get them from Get file metadata and from the `files` entries of Get chat messages. The `claude_file_uploaded` activity in the Activity Feed can carry labels as well. All of this is in beta for Claude Enterprise organizations.